Tool results submitted in the request that pushed a Claude message thread to its compaction trigger do not have to be resent in the replacement thread. Those `tool_result` blocks, like the other new messages of that request, are already accounted for with the rest of the conversation. They are covered by the summary that threshold compaction, a Messages API beta under `compact-2026-01-12`, writes into the `compaction` block.